**Q: Redoing a PIA for an activity we assessed before. What does the claude-for-legal skill require of the new one?**

It has to reconcile with the old one. The `pia-generation` skill in the privacy-legal plugin (anthropics/claude-for-legal) requires a superseding Privacy Impact Assessment (PIA) to say why it replaces the earlier one, what carried over, and what was revised and why. Its template reads:

> "This PIA supersedes the [date] PIA because [reason — scope change, new data category, vendor change, regulatory change]. Conclusions carried over: [X]. Conclusions revised: [Y, because Z]."

The skill's rationale is that a PIA that silently produces different conclusions from a prior PIA on the same activity is a contradiction a reviewing attorney cannot see.